**Q: A teammate told me that environment credentials always beat `--profile` in `ant`, so I should unset them first. True?**

Not with the latest version of `ant`, the Claude API's command-line tool. `--profile` is a global flag that names the profile to use for one command, and on the latest version it takes precedence over both the `ANTHROPIC_API_KEY` and `ANTHROPIC_AUTH_TOKEN` environment variables. You can leave them exported and still run:

```bash
ant models list --profile staging
```

Here `staging` stands for one of your own named profiles. Note the version condition: that order of precedence is tied to the latest release of the CLI. If a command seems to be using the environment's credentials despite the flag, check whether your copy of `ant` is up to date.